**How many quizzes does Claude Platform 101 have?**

*I assumed every part of Claude Platform 101 ends with its own test. How much time should I set aside for all of them, and is there anything at the finish?*

There is just one quiz in Claude Platform 101 on Claude Academy, labeled "Quiz 1 of 1", so you don't need to plan for a test after each part. It takes about 3 minutes. You reach it at the end of the course, directly after the last lesson, "Building with Claude Code". The item that follows the quiz is a completion badge, which is the final entry in the course outline.